`{"type": "code_execution_20250825", "name": "code_execution"}` is the tool definition that enables the code execution tool in the Claude Messages API. With the Anthropic Python SDK, it goes in the `tools` list of `client.messages.create(...)`. This version supports Bash commands and file operations and needs no `anthropic-beta` header. A minimal call looks like this:

```python
import anthropic

client = anthropic.Anthropic()

response = client.messages.create(
    model="claude-opus-5-6",
    max_tokens=4096,
    messages=[
        {
            "role": "user",
            "content": "Use the code execution tool to calculate the mean and standard deviation of [1, 2, 3, 4, 5, 6, 7, 8, 9, 10]",
        }
    ],
    tools=[{"type": "code_execution_20250825", "name": "code_execution"}],
)

print(response.to_json())
```